**Q: Apple Terminal on my Mac. I have "Audible bell" switched on, so Claude Code should beep when it finishes, right? It never does.**

With the default settings it works the opposite way. In Apple Terminal, Claude Code's default notification makes no sound. Claude Code looks at your Terminal profile: if "Audible bell" is off, it sends a bell character, and if the option is on, it sends nothing at all. The bell character it does send can still be visible. With the profile's "Visual bell" option on, the window flashes, and with the Dock bounce option on, the Dock icon bounces while Terminal is in the background. To get an actual beep, leave "Audible bell" on and set `preferredNotifChannel` to `"terminal_bell"` in `~/.claude/settings.json`.